**Would `GetAccountTelemetryDestination` alone let a script list all destinations, try one out, and remove it? I assumed Get was the catch-all for existing ones.**

It covers only reading a single destination by ID. Claude Platform on AWS assigns each of these operations its own IAM action:

| Request | Action |
| --- | --- |
| `GET /v1/organizations/telemetry_destinations` | `ListAccountTelemetryDestinations` |
| `GET /v1/organizations/telemetry_destinations/{id}` | `GetAccountTelemetryDestination` |
| `DELETE /v1/organizations/telemetry_destinations/{id}` | `DeleteAccountTelemetryDestination` |
| `POST /v1/organizations/telemetry_destinations/{id}/test` | `TestAccountTelemetryDestination` |

Your script needs the List, Test, and Delete actions for the three steps you describe, plus Get if it also fetches one destination's details. All four are account-scoped, so grant them with `Resource: "*"`.